Local Falcon is a plugin with a listing in the Claude marketplace, at claude.com/marketplace/plugins/local-falcon. The listing's one-line description calls it an "AI visibility and local search intelligence platform". Below that description, the page offers an "Add to Claude" link and a list of tool names, such as `runLocalFalconScan` and `createLocalFalconCampaign`, that the plugin makes available to Claude.